**What's the mental model for Claude Managed Agents, in a few sentences?**

Claude Managed Agents runs Claude as an autonomous agent, and working with it follows a short cycle. First you define an agent. Next you start a session. Then, while the agent works, you and the agent exchange events.

Four core concepts are worth learning early: agents, environments, sessions, and events. The same cycle and concepts apply whether Anthropic runs the service or you run it yourself with self-hosted Claude Managed Agents, because the hosted service and a self-hosted server share one API. Some features, however, exist only on the hosted service.